**HTTP 403 after using a federated connection in a personal Claude Tag session**

Asking Claude to use a federated connection from a direct message with `@Claude`, or another personal session in Claude Tag, gets the request refused with HTTP 403. Moving the request to a channel where the connection applies fixes it. You can identify this failure by either of two equivalent reasons: `request blocked: this credential only works in channel sessions, not personal ones`, or one that opens with `request blocked: federated connections work only in agent sessions`.